Before a car-rental company links its fleet database to Claude, a developer wants proof of who published the software and how it was built. For an MCP tunnel release in Claude Enterprise, cosign 3 or later checks both the signature and the provenance against Anthropic's release workflow.

The script runs two commands on the Helm chart and on each image, with the same identity and issuer flags:

```bash
(
  set -- \
    --certificate-identity-regexp '^https://github\.com/anthropics/(mcp-gateway|tunnel)/\.github/workflows/publish\.yml@refs/heads/main$' \
    --certificate-oidc-issuer https://token.actions.githubusercontent.com
  for REF in \
    us-docker.pkg.dev/anthropic-public-registry/charts/tunnel@<chart-digest> \
    us-docker.pkg.dev/anthropic-public-registry/images/tunnel-gateway@<gateway-digest> \
    us-docker.pkg.dev/anthropic-public-registry/images/tunnel-client@<client-digest>
  do
    cosign verify "$@" "$REF" > /dev/null &&
      cosign verify-attestation --type slsaprovenance1 "$@" "$REF" > /dev/null &&
      echo "Verified $REF" || exit 1
  done
)
```

`cosign verify` checks the signature, and `cosign verify-attestation` checks the provenance. The digests come from the MCP tunnel releases page. Three `Verified` lines mean that the release can be deployed by those digests.